Flattening user curves, climbing customer acquisition costs and a pipeline that stalls unless the founder is personally involved all suggest that a startup's organic growth has run into its limit. Founder-led selling, such as a well-timed Product Hunt post or personal ties with early customers, works only to a certain point. Most startups reach that ceiling during the Scale phase, says Anthropic's guide "The Founder's Playbook: Building an AI-Native Startup."